Tracing a downstream score back to the CAD run behind it relies on `source_ref`, one of five fields kept for every variant in Anthropic's Claude for Manufacturing plugin, including variants that were never generated. The others are a stable `variant_id` tied to the parameter set, `parameter_values` with an entry for each parameter in `parameters_varied`, the computed `properties`, and a `status` of `generated`, `regeneration_failed`, `skipped` or `hand_authored`. These rows make up the variant manifest, which the design-space-explore skill builds.